Testing a tutoring platform's new assisted-signup feature, a QA engineer named Tomasz has to decide which situations his test plan should cover once a student and a staff member are in a session together. He wants to know how the application can tell whether the session is live, has dropped, or is over.

The feature uses the Zoom Cobrowse SDK, and the Zoom plugin's cobrowse-sdk skill addresses this in the last step of its typical session lifecycle. According to the skill, session events track three states: connected, disconnected and end. This step is listed after the customer has started the session and the agent has joined with the PIN.

Because the skill names disconnected and end separately, Tomasz gives each its own test case. His plan has three rows, one each for connected, disconnected and end, and each row checks the session events for that state.